A children's story app has a "silliness" slider that maps to randomness settings in its Claude API requests. It worked on Claude Sonnet 4.6, but on Claude Sonnet 5.6 requests come back with a 400 error, even when the slider sits at its neutral position.

Claude Sonnet 5.6 rejects any request body containing `temperature`, `top_p` or `top_k`, default values included. Apps migrating from Claude Sonnet 4.6, Sonnet 4.5, Sonnet 4 or Haiku 4.5 have to delete these sampling parameters. The prompt takes over their job, so the slider can instead add wording such as "make the story very silly."

The rule is looser on API versions before `2026-10-21`. There, the error appears only when a parameter has a non-default value, or when `temperature` and `top_p` are sent together.